**What does "47% less time on the typical task" actually mean in Anthropic's elapsed-time results? New to benchmark reports.**

A typical-task figure is a median. For each task, Anthropic took the ratio between two configurations, such as Claude Opus 5.5 with and without the time-matters sentence and `[elapsed 252s]`-style clock, and reported the median ratio across tasks.

Savings appear as ratios, not minutes, because wall-clock time includes tool runs. The test harness's tools set part of that time, and your tools will run at a different speed.

The 47% comes from DRACO, a deep-research benchmark, and carries a caveat. An Anthropic-internal safety check, which customer requests on the Claude API don't have, added time to each request. Agents without the changes made more requests, so the check probably makes DRACO savings look slightly larger.